Because people on the ground have the best ideas, in the view of Seth Hain, Epic's SVP of R&D, it matters that they can freely explore how AI works and bring it into their own workflows. The usage figure reported in Anthropic's customer Q&A with the healthcare technology company points to such exploration: more than half of the use of one tool came from non-developers. That tool was Claude Code.